`chronograph-gp-meeting-prep`, included in the Chronograph LP plugin in the Claude marketplace, prepares an LP (the investor) to meet with their GP (the fund manager). It is an LP-side skill, so the user is the LP and not the GP. It reviews the fund's latest reporting, surfaces period-over-period changes and drafts prioritized questions for GP meetings.